A technician applies the draft by hand, and the maintenance ticket is left untouched by the skill that wrote it. The design follows from an unknown: Limble's public setup guide does not confirm write scope for closing out or updating work orders, so the connection to Limble's hosted MCP server is planned as read-only. Should writing prove possible, it would count as an upgrade with no redesign required. The Claude for Manufacturing plugin's access-ladder reference gives this account of how its `breakdown-diagnosis` skill works with Limble CMMS.